**Q: I went through Anthropic's agent-sdk-workshop repo and none of the example agents match what my team does. Am I stuck picking the closest one?**

No, you can add your own breakout. In the agent-sdk-workshop repository, a breakout is an agent for one use case that workshop attendees run and improve. When your use case isn't chief-of-staff, customer-support, SRE or account intelligence, a new breakout is how you build an agent for it.

The process has seven steps: copy the template, design the scenario, create mock data, write the starting config in `config.py`, write the README, add the breakout to the index, and test it. Step one is a single command:

```bash
cp -r extend/_template 02-breakouts/my-agent
```